Code that runs without errors on `claude-mythos-5-2` has not finished its migration from Claude Mythos 5. Instructions written earlier, including skills and system prompts, should be checked using Anthropic's guidance on reviewing prompts and harnesses designed for earlier models. Latency and cost should be measured again so that the baselines describe Claude Mythos 5.2. The effort level, which controls how deeply the model thinks, should be re-tested by re-running the effort sweep.